# Design Note: Trace Spans Carry Claude Code Content Under Their Own Rules

Claude Code exports three OpenTelemetry signals: metrics, events and, optionally, distributed traces made of spans. Spans are a separate data path, so a review of what events contain doesn't settle what traces contain. This note lists the routes by which session content reaches spans.

**Tool output.** Spans omit tool content by default. `OTEL_LOG_TOOL_CONTENT=1` makes Claude Code attach a `tool.output` span event to the `claude_code.tool` span. It can hold raw file contents, Bash command output, and results from MCP tools, WebFetch and WebSearch, and each attribute is cut at the content limit, which is 60 KB by default. Tool content has a second route, `new_context`, whose gate differs from span to span. Backend filtering or redaction should account for both routes.

**Tool input.** `OTEL_LOG_TOOL_DETAILS=1` puts input-derived attributes such as `file_path` on the `claude_code.tool` span. Under detailed beta tracing, a tracing mode that records more content, the span also gets `tool_input`.

**Conversation content.** When `OTEL_LOG_USER_PROMPTS=1` is combined with detailed beta tracing, spans carry the new user messages, tool results and system reminders sent with each request, system prompt text, and model output. The complete system prompt appears in the `claude_code.system_prompt` event.

**Model output.** Response text in events depends on `OTEL_LOG_ASSISTANT_RESPONSES`. Only response length is recorded by default, `1` adds the text, and an unset variable falls back to `OTEL_LOG_USER_PROMPTS`. The `response.model_output` attribute on the `claude_code.llm_request` span, present under detailed beta tracing, follows `OTEL_LOG_USER_PROMPTS` instead. A configuration with prompts on and `OTEL_LOG_ASSISTANT_RESPONSES=0` therefore keeps responses out of events while model output still appears on that span.